**Configuring a proxy for Claude Desktop**

Proxy settings for Claude Desktop cannot be delivered through a bootstrap URL: a value served that way has no effect. They must come from device management (MDM) or from a local configuration file. Two string settings exist, both introduced on 2026-09-02 in v1.44121.1. A proxy auto-config (PAC) URL goes in `egressProxyPacUrl`, and a proxy server URL goes in `egressProxyUrl`. Their JSON paths are `workspace.egressProxyPacUrl` and `workspace.egressProxyUrl`.